**`GetSampleRate()` and `GetChannelNum()` in the Zoom Meeting SDK for Windows**

`GetSampleRate()` and `GetChannelNum()` are methods of `AudioRawData`, the Zoom Meeting SDK object that carries raw audio. The first returns the sample rate in Hz and the second returns the number of channels. The Windows reference in the partner-built Zoom plugin (anthropics/knowledge-work-plugins) uses both to diagnose a recorded audio file that has no sound, a problem it blames on wrong audio format parameters. After reading `data->GetSampleRate()` and `data->GetChannelNum()`, you play the file with parameters that match. The reference's example is:

```cmd
ffplay -f s16le -ar 32000 -ac 1 audio.pcm
```